**`AnthropicClient` and its namespaces**

`AnthropicClient` is the client object through which the Anthropic SDK for C# sends requests to the Claude API. In a basic program that sends one message, it is constructed with no arguments, after three namespaces are imported: `System`, `Anthropic` and `Anthropic.Models.Messages`.

```csharp
using System;
using Anthropic;
using Anthropic.Models.Messages;

AnthropicClient client = new();
```

The resulting `client` is then used to call `client.Messages.Create`.